**Q: Which C# SDK version has async tools? Managed Agents too?**

Version 13.19.0 of the Anthropic C# SDK, published on 2026-12-09, introduced async tools. Three pieces came with the feature: a `status` field on tool results, a tool named `wait_20261101`, and `capabilities.async_tools`.

Claude Managed Agents was covered in the same release. Both sessions and deployments gained `async_tools`, and custom tools gained `permission_policy`, which is the setting for Managed Agents custom tool policies. A project pinned to 13.18.0 or earlier won't have these additions and needs to move to 13.19.0 or later to use them.